**Is cutting Anthropic off from an EFS bucket reversible, and what's the command?**

Yes, it's reversible. Read "Stop using your bucket" in the Enterprise Frontier Safeguards (EFS) documentation first, then destroy only the seven roles and their policies, using the region and values you applied with:

```bash
AWS_REGION=us-east-1 terraform destroy "-target=aws_iam_role.anthropic" \
  "-target=aws_iam_role.transcripts_and_review" \
  -var "bucket_name=<bucket name>" -var "organization_id=<organization id>" \
  -var "region=us-east-1"
```

Pass `user_profile_id` too if you applied with it. Warnings about `-target` are expected. A later `terraform apply` with the same values recreates the roles. The bucket, lifecycle rules and key stay, so transcripts and review files still expire, while retained data remains until you delete it.